Until now, a landscaping franchise has used Claude only inside a vendor's scheduling product, and it won Anthropic's approval through that vendor's link. Its developers are building an in-house tool that summarizes crew reports by calling the Claude API directly. They have blocked out several weeks for a second application.

They can drop it. The Enterprise Frontier Safeguards (EFS, in beta) approval that a company gets from a vendor's link also covers requests it sends to Anthropic itself. Those requests have their own setup, though. For traffic through the vendor, the vendor connects the company's bucket and key and turns EFS on in its product. For direct traffic, the company follows the Finish setup steps of the main EFS application process. The in-house tool fits the limits, since EFS is for internal use only unless Anthropic approves offering it to customers.